# Troubleshooting three common programmatic tool calling failures

These entries cover programmatic tool calling on the Claude Messages API, where Claude's code calls your tools from a code execution container (tool version `code_execution_20260120` or later).

**Symptom: `invalid_request_error` after setting `tool_choice`.**
Look at the `allowed_callers` field of the tool that `tool_choice` names. If `"direct"` is missing from it, `tool_choice` cannot point to that tool. Two fixes are available. Add `"direct"` to the tool's `allowed_callers`, or take the tool out of `tool_choice` and leave Claude to call it from code.

**Symptom: a call times out even though you replied before `expires_at`.**
The response that pauses for your tool result carries an `expires_at` timestamp, but that moment comes later than the call's timeout, so it is the wrong deadline to plan around. Claude's code gives up waiting for a result after about 4 minutes. Send each result as soon as it is ready, and consider making slow tools run faster.

**Symptom: Claude's code does not parse the tool result correctly.**
Results arrive in Claude's code as strings. Confirm that the tool returns string data that can be deserialized, and spell out the output format in the tool description. This reply carries JSON as a string:

```json
{
  "role": "user",
  "content": [
    {
      "type": "tool_result",
      "tool_use_id": "toolu_01",
      "content": "[{\"customer_id\": \"C1\", \"revenue\": 45000}]"
    }
  ]
}
```

**When the origin of a call is unclear,** inspect its `caller` field, which confirms whether the call was made programmatically from code execution.